**Our admin clicks "Test setup" in the Claude Console, while my script calls activate. I assumed the button was just a dry run and that my call did the real thing. Do we need both?**

They are one operation. For customer-owned storage in Enterprise Frontier Safeguards (beta), the **Test setup** button sends the same request as the Admin API call that activates an External Storage, which is Anthropic's record of your bucket. The Console's name for that record is a storage destination. In the Python SDK the call is `client.beta.organization.external_storage.activate(...)` with the record's ID. Either route asks Anthropic to check your Google Cloud Storage setup. A pass appears as **Ready** in the Console and as the status `available` in the API.